**How workspace limits work on an AWS KMS key for Claude Platform**

With customer-managed encryption keys (CMEK), an Anthropic organization supplies its own AWS KMS key. The key policy written during setup is organization-wide: every workspace in the organization may use the key. An optional condition narrows that access to a list of workspaces, and any workspace missing from the list can't use the key.

The condition refers to each workspace by its compartment ID. The relevant statement has the `Sid` `AllowAnthropicCMEKCrypto`. It allows two actions, `kms:Encrypt` and `kms:Decrypt`, for the principal `arn:aws:iam::915198916910:role/anthropic-cmek-client-us`, and its `Resource` is `"*"`. In the workspace-limited form, its `Condition` block looks like this:

```json
"Condition": {
  "StringEquals": {
    "kms:EncryptionContext:anthropic:org_uuid": ["<ORGANIZATION_UUID>"]
  },
  "StringEqualsIfExists": {
    "kms:EncryptionContext:anthropic:compartment_uuid": ["<COMPARTMENT_UUID>"]
  }
}
```

The two keys use different operators. `StringEquals` tests the organization ID against `kms:EncryptionContext:anthropic:org_uuid`. `StringEqualsIfExists` tests compartment IDs against `kms:EncryptionContext:anthropic:compartment_uuid`. Each value is written as a JSON array, and the second array holds the compartment ID of every workspace that uses the key.

Order matters when the limit is in place. A workspace's compartment ID belongs in the policy before the key is attached to that workspace. A new workspace is therefore created without the key, added to the policy, and given the key afterward.